An accuracy gain from 81.5% to 99.6%, together with an 85% reduction in tokens per query, is the result Anthropic reported on July 10, 2024, for a classification task. The task was moderating comments posted on internet forums, which involved spotting insults, threats and explicit content. Anthropic obtained these figures by fine-tuning Claude 3 Haiku for the job.